**Comparing the Two Tool Families in Planning Center's Claude Listing**

Tool names in the Planning Center listing in the Claude marketplace start with either `groups_` or `people_`. The two families share one pattern and differ in several others.

| Point of comparison | `groups_` family | `people_` family |
|---|---|---|
| Search tool | `groups_search` | `people_search` |
| Names ending in `_create` | None | `people_form_submissions_create`, `people_notes_create` |
| Names about events | `groups_events`, `groups_event_attendances` | None |

Search is the common ground, since each family has a tool whose name is its prefix followed by `search`. The `_create` suffix appears only on the people side, once for form submissions and once for notes.

The groups family is short. Beyond search and the two event tools, it contains just `groups_group_types` and `groups_memberships`, for five tools altogether.

Several subjects on the people side come as pairs of names. Lists are represented by `people_lists` and `people_list_results`. For workflows, the listing names `people_workflow_cards` and `people_workflow_categories`. Fields have `people_field_data` and `people_field_definitions`.

Other people tools stand alone, each with a subject that appears in no other tool name. These are `people_households`, `people_background_checks`, `people_church_campuses`, `people_current_organization` and `people_tabs`. None of the five has a counterpart among the `groups_` tools that Planning Center lists for Claude.